**A subagent that hit a stop but didn't terminate**

A subagent's thread hits a stop other than the budget, and it doesn't terminate. The stop's own reason never shows up on a later idle event either, and after your answer or message the agent can pick the work up again. Claude Managed Agents (beta) with async tools behaves this way when one of the thread's calls was waiting on you as the thread went idle. The idle event then reports the waiting call in place of the stop, with the reason `requires_action`.